Creating, retrieving and buying a shipment from Claude correspond to the tool names `create_shipment`, `get_shipment` and `buy_shipment`. For a pickup, creating, buying and cancelling match `create_pickup`, `buy_pickup` and `cancel_pickup`. All six appear in the tool list of EasyPost, the Claude marketplace plugin that lets a user manage shipping from Claude through a connected EasyPost account.